A 404 when listing plugin marketplaces through the Anthropic Terraform provider can mean that a key asked for an organization other than its own. Only `read:org_audit` or `read:compliance_org_data` keys created for all of a parent's linked organizations can point at a child organization; every other key is limited to its own organization's ID. Keys that have no organization of their own face a different rule and must name an organization on every read. Both rules govern `organization_id` on the `anthropic_beta_plugin_marketplaces` data source.